**Editing a budget proposal: four lines to correct in a Claude cost forecast**

A draft forecast covers a move from a Messages API agent on Claude Opus 4.6 to Claude Managed Agents on Claude Opus 5.6, billed by Anthropic. Four lines need changes.

**Draft line: "Code execution container hours, plus session runtime."**
Delete the container hours. In Claude Managed Agents the session runtime charge, $0.08 USD per session-hour, replaces the container-hour billing model of code execution, so keeping both counts the same cost twice.

**Draft line: "Less Batch API discount on weekend sessions."**
Remove it. Sessions are stateful and interactive and have no batch mode. To gain that discount, the tasks that are not time-sensitive must go through the Batch API, outside Managed Agents sessions.

**Draft line: "Token volume unchanged from last quarter."**
Re-measure. Claude 4.7 and later models, as well as Claude Mythos Preview (`claude-mythos-preview`), have a newer tokenizer, and identical text comes out at approximately 30 percent more tokens than on earlier models such as Claude Opus 4.6. The exact figure depends on language and type of content, so use Token counting with the new model's ID.

**Draft line: "Automatic volume discount at our usage tier."**
Replace it with list prices. Standard usage tiers pay the published model prices. A volume discount might be available to a high-volume user, negotiated case by case, and academic and research discounts might exist too. Enterprise customers open that discussion by emailing sales@anthropic.com or contacting sales from the Claude Console, where custom rate limits, dedicated support and custom terms can also be raised.